A car-repair diagnosis chat works through symptoms on Claude Sonnet 5.6 but sends parts-lookup questions to Claude Sonnet 5.5. Knowing the second model won't use the first one's reasoning, the developer wrote a cleanup function that deletes it from the stored conversation at each switch. When the chat returns to diagnosis, that reasoning is gone.

The cleanup function is unnecessary and harmful. Claude Sonnet 5.6's thinking blocks, which hold its reasoning, carry over only to Claude Opus 5.6, and the API itself drops them from requests to any other model. The app doesn't have to remove anything.

Delete the function and keep sending the full history on every request, whichever model handles the turn. After a switch back, Claude Sonnet 5.6 can read its own blocks again, provided they are still in the messages the app sends.